# Worked example: getting Claude Code running on Alpine Linux

A developer has a fresh Alpine Linux system (Claude Code supports 3.19 and later) and pastes the native install command:

```bash
curl -fsSL https://claude.ai/install.sh | bash
```

It fails with a `not found` error. The command depends on two programs, `curl` and `bash`, and Alpine includes neither by default. The same requirement applies on other musl-based distributions. She installs both with `apk`:

```bash
apk add bash curl
```

That line meets a second requirement too. Claude Code itself needs `bash` or `zsh`, so the `bash` package serves both the installer and the installed program.

She runs the install command again. It shows no progress during the download, so she waits for it to finish, opens a new terminal window, and checks the installation:

```bash
claude --version
```

The reply is a version number in the form `2.1.211 (Claude Code)`, which means that the installation works. Had the shell answered `command not found`, her next step would have been to verify her PATH.

Authentication comes last. The usual route is to run `claude` and follow the browser prompts. She has already set the `ANTHROPIC_API_KEY` environment variable, so when she starts `claude` in her project directory, Claude Code asks whether to use that key. She approves it, and Claude Code skips the login prompt. Setting the variable is only half of the condition, because the approval is needed as well.